**Can I reuse the token estimates from my capacity spreadsheet when I move to Claude Sonnet 5? Text is text, surely.**

Redo them. A tokenizer is the component that splits text into the tokens a model counts, and Claude Sonnet 5 (`claude-sonnet-5`) launched on June 30, 2026 with a new one. It produced approximately 30% more tokens for the same text. As a rough illustration, a document you had recorded at 10,000 tokens would land near 13,000. Treat 30% as an approximation, though, since the exact increase depended on the content and the shape of the workload. Measuring your own typical prompts on Claude Sonnet 5 gives a better number than multiplying every row by 1.3.